**Scoping Exercise: Four Requests for an Inventory Assistant**

A product manager lists what a Claude-powered inventory assistant must do. The team writes TypeScript and calls the Messages API. For each request, the question is how it fits the SDK tool runner, the beta helper that executes tool calls in a loop on the application's behalf.

**"Use the tools on our warehouse MCP server."** No adapter needs to be built. The seven SDKs that include the runner (Python, TypeScript, Java, Go, Ruby, PHP, and C#) turn an MCP server's tools into runner tools. Had the team chosen Rust, it would be writing the manual loop.

**"Stop cleanly if the stock lookup fails."** The helper `generateToolResponse()`, also found under the name `generate_tool_call_response()`, exposes a tool result before it returns to Claude. Code can detect the error there and end the run early or deal with the failure directly.

**"Show answers as they are written, even in long sessions."** The runner supports streaming and compaction, which condenses a long conversation. Compaction comes in a server-side form (beta `compact-2026-01-12`, a `compact_20260112` edit in `context_management`) and a form triggered at a time the application chooses (beta `compact-2026-09-04`).

**"Ask a manager before placing a reorder."** This request differs from the rest, because human-in-the-loop approval is the control need for which the manual agentic loop is recommended. A team that prefers to remain on the runner can ask for approval inside the reorder tool's run function and return a "user declined" result when the manager says no. That gate works in every SDK.